# Questions and Answers on the Early Phases of `/feature-dev`

**What is `/feature-dev`?**
It is the command that runs the 7-phase workflow of Anthropic's Feature Development Plugin, a plugin for building new features.

**Which phases come first?**
Discovery is Phase 1, and Codebase Exploration is Phase 2. Clarifying Questions follows as Phase 3, and Architecture Design is Phase 4.

**Why is there so much work before implementation?**
The plugin's stated philosophy is that "Building features requires more than just writing code." It holds that a developer needs to understand the codebase before changing it, ask questions where requirements are ambiguous, design thoughtfully before implementing, and review for quality once the feature is built.

**What happens in Discovery?**
Phase 1 sets out to understand what needs to be built. An unclear feature request gets clarified. The workflow asks what problem the user is solving and identifies constraints and requirements. It then summarizes its understanding and confirms that summary with the user.

**Phases 1 and 3 both ask questions, so how do they differ?**
Discovery comes before the codebase has been explored, and it concerns the request itself: the problem, the constraints and the requirements. Clarifying Questions comes after exploration, so it reviews the codebase findings alongside the feature request. Its goal is to fill in gaps and resolve all ambiguities.

**What kinds of gaps does Phase 3 look for?**
It identifies underspecified aspects in five areas:

- Edge cases
- Error handling
- Integration points
- Backward compatibility
- Performance needs